**Q: In claude-for-legal's privacy-legal profile, the policy-monitor sweep cadence sits under Integrations with the Slack settings, doesn't it?**

No, it sits under Workflow. In the practice profile of the privacy-legal plugin, the Workflow section covers the intake path, matter workspaces and the policy-monitor sweep cadence. Policy monitoring here refers to `/policy-monitor`, which watches practice against the commitments made in the user's privacy notice. The Integrations section is separate: it covers the status of document storage, the privacy tool and Slack, along with fallbacks. Both are among the nine groups that the `/privacy-legal:customize` skill tells Claude to list, each with a one-line summary of the current value.